**A pre-launch check for customer attribution through Foundry**

Before routing end-customer traffic to Claude through Foundry, confirm a relationship that has nothing to do with the ID's spelling. User profiles are created in one organization, while the Foundry resource is held by an organization that needs a link to it. Missing that link, a request carrying the customer's `uprof_` ID can be refused with status `400` and type `invalid_request_error`. This condition applies to Microsoft Foundry deployments hosted on Anthropic.